**`next.origin` on Claude Code mods API events**

`next.origin` tells a Claude Code mod's hook who triggered a mods API event, meaning an event named for a mods API method such as `fs.read`. Some of these events fire for Claude Code's own actions, and in that case `next.origin.plugin` is `engine` and `next.origin.tier` is `core`. Calls made by built-in mods fire these events as well. Read `next.origin` before the hook refuses one with `{ deny: reason }`.